**Taking the servers offline when I don't know the Deployment's name**

*Mid-restore on self-hosted Claude Managed Agents, Kubernetes. Dispatchers and sandboxes are gone. What now?*

Look up the name by its label and store it in `$server`, then scale down and wait:

```bash
server=$(kubectl -n cma-server get deployment -l anthropic.com/role=server -o jsonpath='{.items[*].metadata.name}')
echo "$server"
kubectl -n cma-server scale deployment/$server --replicas=0
kubectl -n cma-server wait --for=delete pod -l anthropic.com/role=server --timeout=90s
```

Check the `echo` output before you run the last two lines. An empty result is your cue to confirm that `kubectl` points to the right cluster. The `scale` command sets the server Deployment to zero replicas, and `wait` allows up to 90 seconds for the server pods to be deleted. Renaming the databases comes next.